Anyone looking up E2E encryption in the Zoom plugin's Windows Meeting SDK architecture guide, part of Anthropic's knowledge-work-plugins repository, will meet two spellings of the getter. The controller list says `GetMeetingEncryptionController()`, whereas the sample code calls `meetingService->GetInMeetingEncryptionController()` on the meeting service. The names differ only by "In" after "Get". The object that the sample code retrieves is an `IMeetingEncryptionController`.